**Is there any way to give Claude Fable 5.1 a new tool definition in the middle of a conversation without losing its earlier thinking? I thought tool definitions were locked once the chat began.**

There is a beta route on the Claude API. Under `inline-tools-2026-09-15`, you append a `tool_addition` that carries the new definition. This form is append-only, so the content before existing `thinking` blocks stays as it was, which is what the preserved-thinking prefix check verifies. Editing a definition in place would be reported as `tool_schema_changed`, and adding or removing a plain tool as `tool_set_changed`; the appended `tool_addition` is a fix for those breaks. The other approach is to freeze each tool's text and add or withdraw tools by reference.